Conference organizers use an agenda builder to slot talks into rooms. Most placements are simple, but a few involve tangled speaker conflicts. The developer's workaround is homemade routing code that pauses the quick model, sends the hard case to a stronger one, and stitches the reply back in.

The advisor tool on Claude Platform covers this pattern. It pairs two models: a faster executor model, which does the work, and a higher-intelligence advisor model, which the executor can consult mid-generation. The agenda builder keeps its fast model in the executor role, and that model can turn to the advisor while it is still producing its response.

The advisor tool is a server tool, so it runs on Anthropic's infrastructure and the application needs no handler code for it. Server tools can incur additional charges based on their specific usage.